A business journalist is profiling a manufacturer and cares less about its share price than about the people involved, upcoming events and suppliers. She asks whether a financial data connection for Claude lists tools beyond prices and estimates.

FactSet AI-Ready Data, a listing in the Claude marketplace that connects FactSet's financial data and analytics to Claude, names nine more tools she can look at:

- FactSet_EntityReference
- FactSet_People
- FactSet_CalendarEvents
- FactSet_SupplyChain
- FactSet_GeoRev
- FactSet_RBICS
- FactSet_QFL
- FactSet_TermsConditions
- FactSet_UnstructuredContent

By name, FactSet_People, FactSet_CalendarEvents and FactSet_SupplyChain sit closest to her questions. The nine are among the listing's 24 tools, and the "Add to Claude" button adds FactSet AI-Ready Data.